During the summer break, a university's course-advising agent will sit idle, and its maintainer would like to turn off the route to the campus catalog server until September. The **Archive** item in the Claude Console looks like an off switch.

The route in question is an MCP tunnel, a Claude Platform feature in research preview that forwards traffic to MCP servers inside a private network. **Archive**, found in the tunnel's row menu on the MCP tunnels page, works in one direction only. It stops the tunnel from accepting connections right away, and it cannot be undone. In September the tunnel would still be visible under the **Archived** or **All** filter, but it could not be put back into service.

Because the advising agent is coming back, this tunnel should not be archived. That action fits a tunnel that is being retired for good.